**Worked example: reading a Sources block from the review-reputation skill**

Every run of the review-reputation skill in Anthropic's Small Business plugin is meant to end with a Sources block, which gives counts, names the connector actually read on each line, and names failures or caveats. The skill's own example describes a shop that uses Stripe and Zoho Desk:

```
Sources pulled — Apr 28 to Jul 27

  Google reviews (export)      14
  Yelp (web, partial)           6   — page shows most recent only
  Stripe disputes               3
  Stripe refunds                7
  HubSpot tickets               0
  Zoho Desk tickets            12   — 2 open, priority High
  Gmail threads                11
  Shopify orders              182
```

The Yelp line is labeled partial. Without an export, the skill falls back to fetching public review pages, which truncate, paginate and reorder, and it tells Claude to disclose that. Had the owner pasted reviews into the chat, they would have been accepted too and tagged `[Review]`.

Stripe takes two lines because the skill makes two calls: `GET /v1/disputes` via `stripe_api_read`, for disputes created in the window with `reason` and `status`, and `GET /v1/refunds` for the same dates. Refunds are fetched because several of them against one product form a theme before any review appears.

On the Zoho Desk line, two tickets are open with priority High. The skill places such tickets in the Disputes and tickets count and does not leave them only in the theme list.

A shop on PayPal and HubSpot would list those connectors. The skill says that the dash matters as much as the numbers, since an unnamed missing input looks exactly like one with nothing bad in it.